The scope name `org:billing_attribution` belongs to an earlier stage of Linked billing, a Claude Platform beta in which your customers pay for the Claude usage in your product through their own Claude organization. This OAuth scope is now deprecated. It can still be present on an app that was created before the `billing:attribution` scope existed. The two names look alike, so read the prefix carefully: the one beginning with `org:` and written with an underscore is the deprecated one.